**Writing text into a beta system message with the Claude API Go SDK v2**

To put an instruction in a beta system message using Go SDK v2 (API version `2026-10-21`), stop passing `anthropic.NewBetaTextBlock("Be brief.")`, which was the v1 form. Wrap a `BetaTextBlockParam` in the system-specific block type:

```go
anthropic.BetaSystemMessageParamContentUnion{OfText: &anthropic.BetaTextBlockParam{Text: "Be brief."}}
```

A non-beta system message is simpler, as `SystemMessageParam.Content` is just a `[]TextBlockParam`. Beta system messages may also carry `tool_addition` and `tool_removal` blocks beside `text`, and both `NewBetaSystemMessage` and `BetaSystemMessageParam.Content` represent all three kinds with `BetaSystemMessageParamContentUnion`.